A home-made policy linter at a board-game rental service flags an AWS KMS key policy for "inconsistent operators" and proposes merging two checks into one block. The policy restricts which Claude workspaces can use the key.

The mismatch is how Anthropic's workspace-limited `AllowAnthropicCMEKCrypto` statement is written, so the developer rejects the suggestion. Both checks test the KMS encryption context, each with its own condition operator:

```json
"Condition": {
  "StringEquals": {
    "kms:EncryptionContext:anthropic:org_uuid": ["<ORGANIZATION_UUID>"]
  },
  "StringEqualsIfExists": {
    "kms:EncryptionContext:anthropic:compartment_uuid": ["<COMPARTMENT_UUID>"]
  }
}
```

`StringEquals` goes with `org_uuid`, which holds the Anthropic organization ID. `StringEqualsIfExists` goes with `compartment_uuid`, which holds the compartment ID of every workspace that uses the key. Compartment IDs come from the Claude Console's Data retention page or from `compartment_id` in the Get Workspace response. The statement replaces the one with the same `Sid`, and a key already protecting data needs one more statement.